**Leaving the domain dialog box and coming back later**

Closing the domain-proof dialog box doesn't cost a Linked billing developer the TXT record already added: the Claude Console supplies the same record on the next attempt, up to its expiry. To resume, start publishing again, or redo the edit if a live app was being changed. This is the response to DNS that hasn't taken effect, which the Console shows as a domain still reading **Not proven**. Linked billing is in the Claude Platform OAuth beta.